**Q: Which models can advise Claude Mythos 5.2 or Claude Fable 5.2? I was hoping Claude Fable 5.1 would do.**

It won't. The advisor tool, which is in beta, requires the advisor to be at least as capable as the executor, the model doing the main work. An executor running Claude Fable 5.2 or Claude Mythos 5.2 therefore accepts just two advisors: `claude-fable-5-2` and `claude-mythos-5-2`. Anything else, Claude Fable 5.1 and Claude Mythos 5.1 included, returns a 400 `invalid_request_error`.

Claude Managed Agents follows the same rule. If an agent has an advisor, set that advisor's `model` to `claude-fable-5-2` or `claude-mythos-5-2` when you change the agent's model.